Someone tuning a trucking school's study assistant sets each server to run 200 turns at once and budgets memory for exactly 200. The assistant delegates practice-test sections to subagents, and it runs on self-hosted Claude Managed Agents with `store.backend: postgres`.

The budget is short. `scheduler.max_concurrent_turns` is the most turns that one server runs at once, but the server keeps extra slots on top of it for subagent turns alone. Their number is a quarter of the setting's value and never fewer than `4`:

| `scheduler.max_concurrent_turns` | Extra subagent slots |
| --- | --- |
| `128` (default) | 32 |
| `200` | 50 |
| `8` | 4 |

At `200`, one server can run 200 turns plus 50 subagent turns. Workflow agents, which belong to dynamic workflow runs, have a separate limit of the same size as the setting. The setting applies only to the Postgres store.